In a chemistry homework helper written in Go, a student occasionally sees the previous answer repeated when a new question is declined. The backend streams each turn through the SDK helper for message threads (Claude API beta, header `message-threads-2026-08-12`, which keeps the conversation on the server), then displays whatever `thread.LastMessage()` returns.

That accessor explains the symptom. After a refusal, meaning a response with `stop_reason: "refusal"`, the helper's last-message accessor still returns the previous turn's response, or nothing if the refusal came on the first turn. This holds in four SDKs: C# (`thread.LastMessage`), Go (`thread.LastMessage()`), Java (`thread.lastMessage()`) and PHP (`$thread->lastMessage()`). The fix is to read the refusal from the stream's events while the turn streams, and to show the student a suitable notice rather than the accessor's older content.